**Two engineers talk through an approval bot for Claude Enterprise**

Priya was building a chat bot that lets admins answer spend limit increase requests, the asks members file in claude.ai for a higher limit. Marco had used the Spend Limits API before.

**Priya:** For the Approve button, I planned to call `POST /v1/organizations/spend_limits` with the new amount.

**Marco:** The member's limit would change, but the request would not move out of `pending`. Call `POST /v1/organizations/spend_limit_increase_requests/{id}/approve`. It writes the very same per-user spend limit row and resolves the request as well.

**Priya:** I want the card to show how much they have used.

**Marco:** A pending request normally includes `spend_summary`, with the live effective limit and period-to-date spend. It can be `null` if it could not be computed, and it is `null` once the request is `approved` or `denied`, so the card needs an empty state.

**Priya:** The bot messages the member with the outcome. Will they be told twice?

**Marco:** Yes, unless you send `suppress_notification: true` on approve or deny. By default Anthropic emails them.

**Priya:** Can the bot poll every second?

**Marco:** That would consume everything. The organization has 60 requests per minute in total, shared by all eight endpoints, and anything beyond gets 429 Too Many Requests.

**Priya:** I am writing raw HTTP calls. What else do I need?

**Marco:** Put the `anthropic-version` header on every request. Use an Enterprise Admin API key with `read:spend_limits` for the `GET` calls and `write:spend_limits` for the `POST` calls. Errors come in the standard Claude API shape, so log `request_id` from the response body; that is the value to quote to support.